Managing conversation information in Zoom IQ falls under two classic OAuth scopes whose API lists match exactly. One carries the description "Manage your conversations information", while the other, an admin version, reads "Manage all conversations information". According to `classic-scopes.md`, the scope reference in the Zoom plugin of the anthropics/knowledge-work-plugins repository, any Zoom IQ API that appears under one also appears under the other. The first is named `iq_conversation:write` and the second `iq_conversation:write:admin`.